Creating an email campaign, renaming one and updating an email campaign activity each have a tool named for them in a Claude marketplace app. In that order, the tools are `createEmailCampaignUsingPOST`, `renameEmailCampaignUsingPATCH` and `updateEmailCampaignActivityUsingPUT`. All three appear in the tool list of the Constant Contact app for Claude.